To distinguish one user from another, a Claude Office add-in bootstrap endpoint should rely on the Entra token it validates. Putting a placeholder in `bootstrap_url` won't work, because the add-in uses that value exactly as configured and leaves any `{{...}}` in it unexpanded. The same holds for every value except two, the `url` and `headers` of an `mcp_servers` entry, which are the only places where `{{key}}` template interpolation happens.